**Keeping the Video SDK Secret off the frontend**

"NEVER expose!" is the warning that the Zoom plugin for Claude puts on the Video SDK Secret, the credential used to produce Zoom session tokens. Since the tokens depend on that secret, they are created on a server rather than in the frontend. An application built on the Zoom Video SDK UI Toolkit therefore needs a backend, in Node.js, Python or anything else, that hosts a JWT generation endpoint. The plugin marks this server-side step as required.